**What if a user ignores the relaunch?**

*Some of our engineers keep Claude Desktop open for weeks. When I change something in the Enterprise Admin Console that needs a relaunch, can they just never get it?*

No. For a Claude Desktop 3P setting that can't apply live, the user gets 24 hours to relaunch, unless you have changed the **Configuration relaunch window**. Once that time runs out, the app requires a restart, and it restarts on its own after 2 minutes of inactivity.

On Claude Desktop 20.12914.0 or later, the restart can be postponed by as much as six additional hours when the user has unfinished work, so the change may land somewhat later than the 24-hour mark.